**Passing our detector's match label straight through as the block message is the simplest thing. Any reason not to with Inference hooks?**

One strong reason: the blocked user reads it. In Inference hooks, a feature only for Claude Enterprise organizations, the `deny_reason` returned by your AI security server is displayed to the end user whose request was denied. A scanner code that only your team can interpret leaves that person with no way to fix the request.

Compare two messages for the same denial:

- Unhelpful: `SCAN_HIT_14`
- Helpful: "Remove the pasted source code from your message, then send it again."

The second names the kind of content to remove. Translate each detector label into an instruction like that, and stay within 500 characters, because longer text is truncated.